**Q: I put an MCP allowlist in managed settings and assumed it overrides everything. Then a developer added their own `allowedMcpServers` entry and their server loaded. Is that a bug?**

That is the default behavior. When Claude Code evaluates MCP servers, it combines the `allowedMcpServers` entries from every settings scope into a single allowlist. Your managed list doesn't replace a user's list, so users can broaden it in their own settings.

To make allowlists outside managed settings stop counting, set `allowManagedMcpServersOnly` to `true` in managed settings:

```json
{
  "allowManagedMcpServersOnly": true,
  "allowedMcpServers": [
    { "serverUrl": "https://api.githubcopilot.com/*" },
    { "serverUrl": "https://*.internal.example.com/*" }
  ]
}
```

With that setting on, the developer's entry is ignored. Users can still block servers through `deniedMcpServers` entries in their user settings.